Rosa maintains a payments service and has several Claude Code instances working on it together. One of them is stuck at a prompt asking whether it may run a migration command. She is busy reading logs and wonders whether another instance could just send it a note saying "go ahead."

That won't work. Rosa is using Claude Code agent teams, an experimental feature, off by default, that she enabled with `CLAUDE_CODE_EXPERIMENTAL_AGENT_TEAMS=1`. In a team, one session leads and the others are teammates, and agents talk through the `SendMessage` tool. A message sent that way, whether by a teammate or by another Claude Code session that Rosa runs, can't answer a permission prompt for her.

Rosa has to answer the prompt herself where it appears: in the lead session, or in the teammate's own pane if it is a split-pane teammate.